**Managing federation rules from Rust**

A Rust program that creates a federation rule for an organization sends `POST /v1/organizations/federation_rules`, and a `GET` on that path lists the rules. One rule lives at `/v1/organizations/federation_rules/{federation_rule_id}`, where `GET` reads it and `POST` changes it. Adding `/archive` to that path and sending `POST` archives the rule. The Anthropic Rust SDK wraps these five requests as `create`, `list`, `retrieve`, `update` and `archive` on `client.organization().federation().rules()`. Listing gives back `Page<FederationRule>`, and every other call gives back `FederationRule`.

```rust
// RuleListParams -> Page<FederationRule>
client.organization().federation().rules().list(list_params).await
// RuleRetrieveParams -> FederationRule
client.organization().federation().rules().retrieve(retrieve_params).await
// RuleUpdateParams -> FederationRule
client.organization().federation().rules().update(update_params).await
// RuleArchiveParams -> FederationRule
client.organization().federation().rules().archive(archive_params).await
```